**What is the shape of a successful bash code execution result?**

*Same as the Python code execution block, or different type names? Beta Messages API.*

The layout is similar, but every type name has a `bash_` prefix. In the beta Messages API, a `bash_code_execution_tool_result` block requires `content` and `tool_use_id`, and `cache_control` is optional. On success, `content` is a `bash_code_execution_result` with `stdout`, `stderr`, a numeric `return_code`, and a `content` array of `bash_code_execution_output` entries, each holding a `file_id`.

```json
{
  "type": "bash_code_execution_tool_result",
  "tool_use_id": "srvtoolu_abc123",
  "content": {
    "type": "bash_code_execution_result",
    "stdout": "done\n",
    "stderr": "",
    "return_code": 0,
    "content": [
      {"type": "bash_code_execution_output", "file_id": "YOUR_FILE_ID"}
    ]
  }
}
```

The only other form of the block's `content` is a `bash_code_execution_tool_result_error`.